**How to get maximum parallel tool use from Claude in an agent loop**

Suppose you are building an agent on the Claude API that reads many files and runs many searches, and you want it to finish faster. Claude's latest models already call independent tools in parallel with a high success rate. Prompting can raise that rate to about 100 percent.

**Step 1: Add the instruction.**

```text
<use_parallel_tool_calls>
If you intend to call multiple tools and there are no dependencies between the tool
calls, make all of the independent tool calls in parallel. Prioritize calling tools
simultaneously whenever the actions can be done in parallel rather than sequentially.
For example, when reading 3 files, run 3 tool calls in parallel to read all 3 files into
context at the same time. Maximize use of parallel tool calls where possible to increase
speed and efficiency. However, if some tool calls depend on previous calls to inform
dependent values like the parameters, do NOT call these tools in parallel and instead
call them sequentially. Never use placeholders or guess missing parameters in tool
calls.
</use_parallel_tool_calls>
```

**Step 2: Repeat it on Claude Fable 5.1.** If the agent runs a long loop on that model, deliver the instruction after every round of tool results, as a turn-scoped system message.

**Step 3: Use adaptive thinking.** With `thinking: {type: "adaptive"}`, Claude determines when to think and how much. Claude 4.6 and later models and Claude Mythos Preview support it, and it is the recommended choice for multistep tool use, complex coding and long-horizon loops.

**Step 4: Ask for reflection between rounds.** Thinking that happens between tool calls is called interleaved thinking, and your prompt can steer it. Tell Claude to weigh the quality of the results it received, plan and iterate in its thinking, and then take the best next action.